A consultant advises two clients in the same week. One is developing a wearable monitoring device and the other a new oral medicine. Both drafted study plans with Claude, and both ask what their early meeting with the FDA is called so they can put it on the project timeline.

The clinical-trial-protocol skill in Anthropic's `anthropics/healthcare` repository handles both medical devices and drugs, and it lists an FDA Pre-Submission meeting as required before proceeding with a clinical study. According to the skill, that meeting is a Q-Submission for devices and a Pre-IND for drugs. The device client therefore plans a Q-Submission, and the medicine client plans a Pre-IND. Neither can skip it on the strength of the generated draft, since the skill's disclaimer says its protocol is no substitute for the meeting.